**`PUT` and `GET` statements and the Snowflake SQL API**

`PUT` and `GET`, the Snowflake SQL statements for stage file transfer, do not work through the Snowflake SQL API v2. A driver is needed for them. The reference in the snowflake-api skill of Anthropic's claude-tag-plugins repository lists them as unsupported statements and adds that some stored procedures returning Arrow-format result sets also fail when run through the API.